**Sprites Plugin: Questions and Answers**

*What does the Sprites plugin let Claude do?*
Sprites is listed in the Claude marketplace as a plugin that lets Claude manage a user's Sprites, which are Linux computers for running code. The plugin's MCP server, the part that provides its tools, covers all of the user's sprites and gives full access to create and manage them.

*What does the listing say about safety?*
It describes that creation and management as happening "in a safe way". The phrase is the listing's own description.

*What problem is it meant to solve?*
The listing frames the problem as a question that comes up while working with Claude on an idea: "where should I run a blob of code". It claims that Sprites are the simplest answer.

*Are there tools for checkpoints?*
Yes, the server has four. `checkpoint_create`, `checkpoint_get`, `checkpoint_list` and `checkpoint_restore` are named for creating, getting, listing and restoring checkpoints.

*Are there tools for network policy?*
The Sprites MCP server has two, `policy_network_get` and `policy_network_update`. One is named for getting the network policy and the other for updating it. Both names begin with `policy_network_`, with the word "policy" ahead of "network".

*Which verb do the checkpoint and network policy groups share?*
Only "get" appears in both, in `checkpoint_get` and `policy_network_get`. Create, list and restore belong to the checkpoint group, and update belongs to the network policy group.